A help-desk ticket router keeps one config file of model names. Its developer is testing both ways of using Claude through Google Cloud and wonders whether the same strings can be reused everywhere.

For Claude 4.6 and later models, they can. Those models use their Claude API IDs on both Claude Models on Google Cloud (Anthropic managed) and Claude Models on Google Cloud (Google managed).

Models earlier than Claude 4.6 need a per-offering entry. The Anthropic managed offering takes the Claude API ID unchanged. The Google managed offering takes that ID with `@` replacing the hyphen before the snapshot date, the date at the end of the ID. For the router's Haiku model:

```text
Anthropic managed: claude-haiku-4-5-20251001
Google managed:    claude-haiku-4-5@20251001
```

Only that last hyphen changes. The hyphens in `claude-haiku-4-5` stay as they are.